**Q: Am I right that it's worth pinning the Zoom React Native Video SDK version and wrapping its helpers and events in our own layer, or is that overengineering?**

You're right, according to the partner-built Zoom plugin for Claude in the anthropics/knowledge-work-plugins repository. Its React Native Video SDK troubleshooting notes warn of a large API surface drift risk: the React Native reference includes many helpers, enums and types, and these evolve over releases. The notes recommend both measures you describe. One is pinning versions. The other is keeping app-level adapter boundaries, meaning a layer in your own app's code, around the helper and event APIs.